**Q: A colleague told me the Premium seat on Claude Team is $100 a month flat. Is that right?**

Only with annual billing. On the Claude Team plan, a Premium seat costs $100 per member per month if the organization is billed annually. Billed monthly, the same seat costs $125 per member per month. The price is per member, not a flat fee for the team, so each person given a Premium seat adds that amount. Both numbers are US prices and exclude applicable taxes; pricing, currency and tax treatment differ by region, and Anthropic may change prices and plans at its discretion. The page at claude.ai/upgrade lists what currently applies where you are.